The reconnect pattern for a Claude Managed Agents session has two phases: list the past events first, then tail the live ones. A client that comes back in the middle of a session reads the event history and records the ID of every event in it. It then follows the live event stream and skips each event whose ID it has already recorded. An event that appears in both the history and the stream is therefore handled once. In the Anthropic Java SDK, both calls are under `client.beta().sessions().events()`: `list(session.id())` for history and `streamStreaming(session.id())` for live events.